An insurance-claims assistant sends damage assessments to an outside adjuster system, which labels each job "submitted", "in review", "approved" or "timed out". Copying those labels straight into the progress field of the tool answer felt natural. The Messages API rejects the request before calling Claude, with a 400 `invalid_request_error`:

```text
Input should be 'running', 'completed' or 'failed'
```

With async tools, the `status` of a `tool_result` block is a closed set: `"running"`, `"completed"` and `"failed"` are the only valid values. The code needs a translation step, for instance "submitted" and "in review" to `"running"`, "approved" to `"completed"`, and "timed out" to `"failed"`. The adjuster's own label can go in `content`. A failed result needs non-empty, text-only `content`, and a request that has a running result needs the wait tool in `tools`.